**`CwdChanged` and `DirectoryAdded`**

`CwdChanged` is the Claude Code hook event that fires when the working directory changes, for example when Claude executes a `cd` command. It is useful for reactive environment management with tools like direnv:

```json
{
  "hooks": {
    "CwdChanged": [
      {
        "hooks": [
          {
            "type": "command",
            "command": "direnv export bash > \"$CLAUDE_ENV_FILE\""
          }
        ]
      }
    ]
  }
}
```

Claude Code runs `CLAUDE_ENV_FILE` as a script preamble before each Bash command. `DirectoryAdded` fires when a working directory is added mid-session via `/add-dir` or the SDK `register_repo_root` control request.